The `tags` field on a Compliance API chat record always holds an object and is never `null`. For Claude Enterprise chats it comes back as `{}` in cases such as these: the chat has no tags, it belongs to a project, it was deleted (so `deleted_at` is set), or its organization isn't eligible for tags. A project's own tags never appear in this field. Once a chat leaves its project, the field shows the chat's own tags again.